**Who is exempt from retaining data for 30 days?**

Thirty days of data retention is a condition of using Claude Opus 5.6 that never applied to Claude Opus 5.5. One group is excused from it: organizations that are eligible to run Claude Opus 5.6 under zero data retention (ZDR). Everyone else must meet the requirement. Customers who are on Legacy ZDR, or who access Claude through a cloud platform, should settle whether retention has to be enabled before they change models.